`BetaManagedAgentsWebFetchURLSourcesParams` sets which sources contribute URLs the `web_fetch` tool may fetch in the Claude Managed Agents beta API. Its keys matter when `web_fetch` is limited to URLs the conversation has already shown the model, whether in a user message, a custom tool's result, or an earlier `web_search` or `web_fetch` result. Under that limit, each key narrows one of those sources, and each defaults to "all".